Release notes for an in-house Claude add-on at a car-wash franchise say only "fixes," because its developer assumed that the uploaded files used the company's encryption key and the descriptive text did not.

He can write fuller notes. On Claude Enterprise with customer-managed encryption keys (CMEK), where data is encrypted under the organization's own key, plugin versions in the Plugins API are covered beyond their files. For each version, the key encrypts the display name, description, version number, release notes, files, and list of components, such as its skills and commands.

A different record is only partly covered, so the same assumption shouldn't be flipped everywhere. For Security posture attestations, the organization's key encrypts the comments, but not the rest of each attestation.